**I'm the owner of our organization on the Claude Team plan. How do I add Benevity for the team?**

On Team and Enterprise plans, an organization owner adds the Benevity connector from the admin area of Claude. The connector gives Claude access to Benevity's database of verified nonprofit organizations. The steps are:

1. Navigate to Admin settings > Connectors.
2. Select Browse connectors.
3. Find and select Benevity.
4. Select Add to your team.

Note that the owner's path starts in Admin settings, whereas individual users work from Settings > Connectors. No Benevity account or authentication is required, and the integration carries no extra charge on paid Claude plans.